**Reference: Tools and Starter Prompts of Domain for Anything by WeInc**

*Purpose.* Domain for Anything by WeInc appears among the plugins in the Claude marketplace. From a chat, it points a domain that the user owns at something the user already has in use, with secure https and a single DNS change.

*Tools.* The plugin gives Claude nine tools:

```
connect_my_domain
disconnect_my_domain
import_page
is_my_domain_working
is_this_domain_free
my_domains
my_websites
point_my_domain
publish_website
```

*Starter prompts.* Starters are ready-made opening requests. The plugin has five, and four of them echo a tool name:

| Starter prompt | Tool with similar wording |
|---|---|
| "Connect my domain" | `connect_my_domain` |
| "Point my domain to my Notion page" | `point_my_domain` |
| "Use my own domain" | none by that name |
| "Is this domain free?" | `is_this_domain_free` |
| "Is my domain working?" | `is_my_domain_working` |

The remaining five tool names, `disconnect_my_domain`, `import_page`, `my_domains`, `my_websites` and `publish_website`, have no starter with matching wording.

*Pages and websites.* Pointing a domain at an outside link is only one use. The plugin can also place a page made in Claude on the user's own domain, and it can do the same for a WeInc website. The WeInc website case carries a condition: using one's own domain for it is part of WeInc's Starter offering.